The tres-rollup-rules skill in the TRES Finance plugin for Claude Code sets three conventions for the rollup rules (sub-transaction aggregation rules) that Claude creates. First, always set `createdBy: "AI"`, which attributes the rule to AI in the audit trail. Second, leave out `startDate` and `endDate` unless the user wants the rule bounded, since omitting them makes the rule open-ended. Third, include only the optional filter fields that the user or the analysis actually set: unused ones are omitted from the `rule` object rather than sent as `null`.